The developer behind a ski resort's lift-maintenance planner got tired of nudging the agent by hand. She added a small handler: whenever a turn stops at the tool limit, the client tells the agent to keep going.

Her handler does the right thing for self-hosted Claude Managed Agents, where a turn that ends with `tool_use_limit_reached_error` continues when the client sends a `user.message`. The handler is incomplete, though. With the continuation automated, every stop is followed by another message, and a session with no budget can spend an unlimited amount.

The missing piece is a session budget, which she should set on each session that her client continues automatically. A Managed Agents budget's amount is given in cents, so `"500"` means $5 and not $500.